Checking whether Common Room "sourced" an opportunity depends on having a created-date field, and when that field is absent the timing can't be verified. It is one of several fields to identify: the Opportunity's stage, amount, type, created date and close date, plus the Account's domain or website. Each has a `cf_…` id that goes into `properties`, and its value is read from `customFields.cf_…`. The Common Room plugin's roi-attribution skill finds them by listing `CustomField` objects filtered on `entityType`.